**`/modernize-review-pane`**

```
/modernize-review-pane [flagged|p0|all] [filter]
```

This command of the live pane in Claude Code's code-modernization plugin opens a review deck for business rules. The deck pages through rule cards in the band above the prompt. Every card shows the rule, its citation, its Given / When / Then, the suspected defect and the question for an SME (subject-matter expert). Once a rule has received a verdict, its card also shows that verdict and the reviewer's note.